# Reviewing a pre-async event loop for Claude Managed Agents

A teammate wrote a client for Claude Managed Agents (beta, header `managed-agents-2026-04-01`) before async tools were in use. Async tools let the agent keep working and answer messages while its tool calls run, making those calls from short scripts that it writes. The teammate now creates sessions like this in the Python SDK:

```python
session = client.beta.sessions.create(
    agent=agent.id,
    environment_id=environment.id,
    async_tools={"type": "enabled"},
)
```

The event handling around this call was left unchanged. The review raised four comments.

**Comment 1: the trigger is wrong.** The loop waits for `session.status_idle` and executes every call listed there. With async tools on, act on the event of each call, such as `agent.custom_tool_use`. More than one idle event can name the same call, so the loop could run a deploy twice. Track which calls have started and run each a single time.

**Comment 2: results are paired by position.** The code treats the event following a call as that call's result. Unrelated events can land in between, so pair them by call ID.

**Comment 3: every `user.custom_tool_result` is logged as "sent by us."** That label can be false. The server writes the same event type when it closes a call, and one of the agent's scripts can send it too.

**Comment 4: reconnect starts from the newest event.** After a dropped stream, the client ignores what came earlier. The agent may have made calls during the gap, and the client has to answer those. A webhook is no safety net here, because a webhook for the call might never come. Hold a stream open, or also list the events of sessions whose status is `running`.